**Q: Does rotating our client auth setup send a live Linked billing app back to Anthropic?**

No. In the Claude Platform OAuth beta, changes to client authentication on a live Linked billing app don't start a review, and neither do changes to the app's permissions. Four things do start one: the app's name, its logo, its homepage, and its redirect URIs. Editing any of those puts the app in the **In review** status and limits new connections to test users until Anthropic approves. Organizations with invoiced billing, meaning that Anthropic invoices them for API usage, are treated differently. For them, even edits to those four items don't trigger a review.